**Q: Can apps outside my Kubernetes cluster connect straight to port 8400 on the self-hosted Claude Managed Agents server? I figured it does HTTPS.**

It doesn't. Port 8400 serves plain HTTP, and the requests that your applications send carry the server API key. Before any client outside the cluster connects, place a load balancer or ingress that terminates TLS in front of the `cma-server` Service, the Kubernetes Service for the servers.

Once that is in place, test it from outside the cluster, with your hostname in place of `<host>`:

```bash
curl -s https://<host>/cma-server/healthz
```

The expected response is:

```json
{"status":"ok"}
```